**Sandbox `reason` `cannot_start` (Claude Desktop SSH sessions)**

`cannot_start` is one of the `reason` values from the sandbox status check that Claude Desktop 2.26454.0 or later runs on an SSH host. It means that the sandbox is turned on but isn't running, for example because a Linux host lacks the dependencies. The session shows: "Shell commands on `<host>` are running outside your organization's sandbox, which couldn't start". To fix it, check the host first, then install the sandbox dependencies on it and start a new session.